The Zoom plugin for Claude's reference "Web: Joining Meeting Timeout / Browser Restriction" names three common root causes of join timeout and browser restriction errors in the Zoom Meeting SDK for web. The first is network blocks, where organization policy blocks WebSocket, media or Zoom domains. The second is CSP (Content Security Policy) or proxy rewriting that breaks SDK resources. The third is mixed content or non-HTTPS, and the reference ties this cause to development environments.